**`anthropic::Error::other` for an unrecognized custom tool permission**

`anthropic::Error::other(...)` is what a Rust event loop for Claude Managed Agents (beta) returns when an `AgentCustomToolUse` event has no `evaluated_permission`, or one other than `Allow`, `Ask` or `Deny`. The tool is not executed, and the session remains open after the loop returns. `Deny` is a different case and not an error: its arm is empty, since the server supplies the answer to that call.

```rust
// Permission = BetaManagedAgentsAgentEvaluatedPermission
// arms of: match &call.evaluated_permission (Allow and Ask arms omitted)
Some(Permission::Deny) => {}
other => {
    let problem = format!("Not running {}: its permission is {other:?}", call.id);
    return Err(anthropic::Error::other(problem));
}
```